Getting a message through to a session that has hit its spending limit requires changing the limit first. In Claude Managed Agents (beta), for a session with async tools, that means either setting a higher amount or removing the limit altogether. Without one of those changes, the API answers a `user.message` event with a 400. The limit in question is the session's budget.